**Async tools and tool confirmation in Claude Managed Agents**

Async tools change what pauses when a Claude Managed Agents tool call needs approval. Ordinarily, a call under the `always_ask` permission policy makes the session emit `session.status_idle` and pause until the client sends a `user.tool_confirmation` event. With async tools, the wait is limited to the one call that asks for confirmation. The `session.status_idle` event might not come at all, so it cannot be counted on as the cue that an approval is pending.